Two partners at a skincare startup disagree about their next ad. One wants the image model to build a whole new picture from a creator's selfie. The other says the ad works only because viewers believe a real person shot it, so the photo should barely be touched.

The QuickDesign skill in anthropics/claude-plugins-community sides with the second partner. Its avatar reference contrasts two ways of prompting `nano-banana-2`. Edit-style prompts ask it to change one part of the supplied photo, and compose-style prompts ask it for a new frame. For UGC (user-generated content) ads whose appeal is real-creator authenticity, the reference states that "edit-style is the correct default" and calls compose-style "the regression".

Its reasoning is that composing discards the photo's lighting, grain and lo-fi feel, while editing keeps them. In practice the prompt opens with "Edit @Image1", naming the selfie, rather than "Compose".